**Design note: a team request board built as a custom Claude artifact**

**Goal.** Give the operations team one page for incoming requests. The page will be a custom artifact, meaning an interactive page that Claude builds from scratch for our request. It opens beside the conversation and has its own link, so the whole team can work in the same page.

**Saved requests.** We will tell Claude which fields the board should keep. Saved entries persist for whoever opens the artifact next and survive later changes that Claude makes. Saving needs a paid plan, and each artifact has a storage limit listed in the Help Center.

**Live tasks from Asana.** An artifact can read from connected tools and make changes in them, also on a paid plan. Every teammate must connect their own tools, because live data uses the connections of the person using the page and not the creator's. Anything Claude copies in from the creator's tools is visible to everyone who can open the board, so the creator reviews it before sharing.

**Claude inside the page.** Asking in the conversation to add Claude to the artifact lets teammates use Claude within the board, with no setup. Each person's use counts toward their own plan, like any other message.

**Files.** We will ask Claude for a button that downloads the entries as a spreadsheet; a PDF is also possible. For files coming in, people in our organization who can edit the artifact can upload images, PDFs or spreadsheets saved as CSV.